**An OAuth prompt for Slack in Claude Code**

A prompt to authenticate into a Slack workspace via OAuth is expected behavior for a Claude Code user who has just loaded Slack's integration. Configuration of the Slack MCP server happens automatically at load time, and the sign-in step is left for the user to complete. This is how the Slack plugin from the `partner-built/slack` folder of Anthropic's knowledge-work-plugins repository behaves in Claude Code.